The `content` of a `failed` result that ends an async tool call early on the Claude Messages API has three parts, in order. It begins with what identifies the work, such as the job ID. Any output not yet sent comes next. It closes with `This tool call was stopped before it finished. Its outcome is unknown.` An async call is one previously answered with `status: "running"`.

```json
{
  "type": "tool_result",
  "tool_use_id": "toolu_01",
  "content": "Job 12: FAILED test_login. This tool call was stopped before it finished. Its outcome is unknown.",
  "status": "failed"
}
```